Two things can go wrong when summarizing a round of eval work on a Claude app: some attempts end in an error or get truncated, and a cost may be impossible to compute. Failed and cut-off attempts are tallied beside the averages and kept out of them, while the missing cost is written as "not measured" instead of `$0`. Both conventions belong to the extra hillclimb results page, the static HTML page that a hillclimb (iterative, eval-scored improvement) can add on top of `report.html`.